A school district's desktop administrator tidied a local grading connector by moving each operating system's program path into its own block and deleting the shared one. On laptops that had not been updated, the connector vanished.

Mixed versions of Claude Desktop on 3P explain it. In a `managedMcpServers` entry, which configures one MCP server, `platformOverrides` holds per-system replacements under `win32`, `darwin` and `linux`. Older versions ignore this setting and use the entry's own values. Those versions, and some later ones, drop a local (`stdio`) entry that has no `command` of its own. Until all devices are updated, put the Windows values in the entry itself and override only the other systems:

```json
"command": "C:\\Tools\\grades.exe",
"platformOverrides": {
  "darwin": { "command": "/opt/tools/grades" },
  "linux": { "command": "/usr/local/bin/grades" }
}
```

The entry now has its own `command`, and versions that understand `platformOverrides` replace it on macOS and Linux.